A backend developer at a logistics startup keeps seeing posts on X about designing loops instead of prompting a coding agent, and each post seems to mean something different. She wants one clear reference from the people who build the tool she uses.

The article "Loop engineering: Getting started with loops" covers this. Delba de Oliveira and Michael Segner wrote it about Claude Code, and it was published on June 30, 2026. It explains how the Claude Code team defines agentic loops and gives practical guidance on progressing through four types: turn-based, goal-based, time-based, and proactive loops. For each type it says when to use it. It also covers how to maintain code quality while managing token usage, so she can read it to decide which type fits her work.